**I keep repeating the same `Events.Send(...)` boilerplate for messages, confirmations and tool results. Can I wrap it once?** *Claude Managed Agents, C#.*

Yes. Accept a `BetaManagedAgentsEventParams`, and a single line covers any client event you send to a session in the Managed Agents beta. The event types need the `Anthropic.Models.Beta.Sessions.Events` namespace.

```csharp
using Anthropic.Models.Beta.Sessions.Events;

var events = client.Beta.Sessions.Events;
Task Send(BetaManagedAgentsEventParams e) => events.Send(session.ID, new() { Events = [e] });

await Send(new BetaManagedAgentsUserMessageEventParams
{
    Content = [new BetaManagedAgentsTextBlock { Text = "Write a script that sorts a CSV by date" }],
});
```

That example posts a user message whose `Content` holds one text block. Open the stream with `events.WithRawResponse.StreamStreaming(session.ID)` before this send, since a stream delivers only later events.